After choosing one starting model for the whole company, Samir hears that backend developers still see a different model when they open Claude Code in the terminal.

The organization default model in Claude Enterprise, set at Organization settings > Models, applies to new conversations in chat, Claude Cowork, the unified Claude experience, Claude Code (CLI 2.1.199 or later), and Claude for Microsoft 365. Samir has several things to check. If a model is also pinned for Claude Code through managed settings, that setting takes precedence for the CLI and IDE. Developers on a CLI version before 2.1.199 fall outside the supported range. If the selected model isn't available in a product, Anthropic's recommended default is used there.

The model picker is also sticky by default, so new conversations start on the model a member last used unless "Always start with the default model and effort level" is on.